A configured spend-limit row is what `GET /v1/organizations/spend_limits/{id}` hands back in the Claude Enterprise Spend Limits API. When its `amount` is `null`, the row says just one thing: no numeric limit has been set there. It does not say that the member is unlimited. Telling unlimited apart from included-usage-only takes the member's effective row, listed by `GET /v1/organizations/spend_limits/effective`, where `null` does mean unlimited and `"0"` means nothing beyond the plan's included usage.